**I assumed `./app/[slug]` in Claude Code's sandbox `allowRead` opens that one folder and nothing else. A teammate says it can expose more. Who's right?**

Your teammate. The entry does cover the directory named `[slug]`, but the brackets double as a pattern in every `sandbox.filesystem` list on macOS, and in `denyRead` and `allowRead` on Linux and WSL2. As a pattern, they match any path under `app` whose name is a single character taken from `slug`, for example `app/s` or `app/g`.

With the entry in `allowRead`, sandboxed commands can reach those extra paths. The same happens with `allowWrite` on macOS. If any such path should stay out of reach, rename it.